**How to add client-side refusal fallback for Claude Fable 5 in Python**

Claude Fable 5 runs safety classifiers on every request, and a blocked request ends with `stop_reason: "refusal"`. The Anthropic Python SDK (`anthropic>=0.108.0`) includes beta middleware that retries such a turn on another model. It serves platforms where server-side fallback is not currently available (Amazon Bedrock, Vertex AI, Microsoft Foundry and the Message Batches API) and any app that wants the fallback logic in its own client. It cannot be combined with the server-side `fallbacks` parameter.

Step 1 is to install the middleware once, when the client is created. The list is the fallback chain, and individual requests need no `betas` argument.

```python
from anthropic import Anthropic, BetaFallbackState, BetaRefusalFallbackMiddleware

client = Anthropic(
    middleware=[BetaRefusalFallbackMiddleware([{"model": "claude-opus-4-8"}])],
)
```

Step 2 is to create the state object a single time. It records the model that accepted a request, and reusing it across turns keeps follow-ups pinned to that model.

```python
state = BetaFallbackState()
```

Step 3 wraps a non-streaming call in the state. A refused Fable 5 turn is retried on Opus 4.8 transparently, and `message.model` names the model that served it.

```python
with state:
    message = client.beta.messages.create(
        model="claude-fable-5",
        max_tokens=1024,
        messages=[{"role": "user", "content": "Hello, Claude"}],
    )
print(f"served by: {message.model}")
```

Step 4 covers streaming, where both contexts are entered in one `with` statement. After a refusal, the middleware splices the fallback model's events onto the stream that is already open.

```python
with (
    state,
    client.beta.messages.stream(
        model="claude-fable-5",
        max_tokens=1024,
        messages=[{"role": "user", "content": "Hello, Claude"}],
    ) as stream,
):
    for event in stream:
        if event.type == "text":
            print(event.text, end="", flush=True)
    final = stream.get_final_message()
print(f"\nserved by: {final.model}")
```